**Q: What's on the `_summary` tab of a tabular-review workbook?**

In the Excel workbook produced by the tabular-review skill of Anthropic's corporate-legal plugin (repository anthropics/claude-for-legal), `_summary` is the fourth sheet. The skill's Excel Output Spec assigns it four kinds of content:

- The document count, the column count and the run date.
- For each column, counts of the cells in the states answered, not_present, unclear and needs_review.
- The list of columns that the normalization pass flagged.
- The verification reminder text.

The spec also tells Claude not to write the review table without this sheet and the `_schema` sheet of column definitions.